`allowed_domains` and `blocked_domains` on the `web_fetch_20250910` tool control which domains the web fetch tool of the Claude Messages API works with. The first is a list of domains to allow fetching from, and the second is a list of domains to block fetching from. Each one is optional and takes an array of strings or null.

```json
{
  "type": "web_fetch_20250910",
  "name": "web_fetch",
  "allowed_domains": ["example.com"]
}
```